# Worked example: tidying an older container with Google Tag Manager Skills by PaidSync.ai

Suppose a marketer inherits a Google Tag Manager container, the set of tags, triggers and variables, which still holds Universal Analytics tags. In the Claude marketplace's Marketing and APIs categories she finds Google Tag Manager Skills by PaidSync.ai, made by PaidSync. The plugin carries the Verified developer tier, which tells her that Anthropic has verified the developer's identity. What each skill does below is as PaidSync describes it.

**First, the conversion tags.** Before removing anything, she runs `gtm-conversion-tags-check`. It checks every conversion tag in the container and the trigger each one fires on. Its coverage includes Google Ads conversion tags and Conversion Linker, GA4 events, and event tags for Meta, LinkedIn, TikTok and Microsoft UET.

**Next, the leftovers.** She turns to `gtm-cleanup`, whose job is to find what the container no longer needs and to plan a safe cleanup. Her Universal Analytics tags fall within its scope. So do paused tags, duplicate tags, unused built-in variables, and any triggers and variables that nothing uses.

**Last, the review.** A cleanup is a change to the container, so she uses `gtm-publish-review` before it goes live. The skill sets a workspace or version against the live version and covers what is added, removed or changed, with the risk of each item and a preview test. It also plans the rollback, which is the way back from the change.